**Claude Sonnet 5.5 and Claude Haiku 5.5 as the model you move to**

Claude Sonnet 5.5 has two readable sources among Claude Opus 5 and the Fable, Mythos, 5.5, and 5.6 models: its own thinking blocks and those of Claude Haiku 5.5. Within that same set, Haiku 5.5 reads nothing but its own blocks. Both models share one ability with every Claude model, which is reading blocks from Claude Opus 4.8, Sonnet 5, Haiku 4.5, and earlier Opus, Sonnet, and Haiku models.